The address mcp.superclock.app is where the connector in Claude's iPhone alarm plugin points. That plugin, which lets a person set real alarms on an iPhone by talking with Claude, ships one connector together with its skills. Both the connector and the plugin carry the same name, Superclock, in the Claude marketplace listing.